Streaming answers in a museum guide app sometimes show two pieces fighting for the same slot: a half sentence from claude-opus-5, which refused, and a marker from the backup model. The app's Claude API requests use server-side fallback, where a fallback model steps in after a refusal, and enable Resumable Messages (beta, header `resumption-2026-10-08`).

With this combination, the complete blocks of the model that refused stay in `content`. An incomplete block does not stay, so the app should remove it from the screen.

The stream marks which block to drop. Any block that closes with `incomplete: true` is left out, and the `fallback` block then takes that block's `index`. If the block at `index` 3 closes as incomplete, the `fallback` block becomes number 3, and the app's assembled `content` should hold the `fallback` block in that position.